A developer scanning the Claude Platform on AWS models for async tools in Claude Managed Agents finds Fable, Opus, Sonnet, and Haiku entries, and no Mythos entry. Async tools (beta) let the agent answer messages while its tool calls are still running. If the agent is meant to use Claude Mythos 5, Claude Mythos 5.1, or Claude Mythos 5.2 with that feature, the platform has to be one of the other two: Claude Models on Google Cloud (Anthropic managed) or the Claude API.